A receipt-scanning feature in a Swift app passes its picture to the session just as Apple's Foundation Models framework normally expects. Translation into the image format of the Claude API happens inside Claude for Foundation Models, the beta package for the OS 27 betas. The condition is on the model: its `ClaudeModel` capabilities need to include image input, and a model with that capability declares what the framework calls vision.